Team or department isolation assigns Claude Platform workspaces to different groups for two purposes: cost allocation and access control. An engineering team might get developer access, a data science team its own API keys, and a support team limited access for customer tools. These arrangements rely on workspace roles and API keys. Both work differently on Claude Platform on AWS and on Claude Models on Google Cloud (Anthropic managed), so check how access works on those platforms before planning workspaces there.